**Where does the model name go in a raw Bedrock request to Claude?**

*I've always passed `model` next to `messages` when using Anthropic's SDKs. Now I'm hand-building an HTTP request to Amazon Bedrock's `bedrock-runtime` endpoint with cURL. Do I put the model in the JSON the same way?*

In a raw request, the model ID is part of the URL, in the path `/model/{model-id}/invoke`. For example, `/model/us.anthropic.claude-opus-5-6/invoke` targets `us.anthropic.claude-opus-5-6`. The JSON body of a basic call then holds three fields: `anthropic_version` set to `bedrock-2023-05-31`, `max_tokens`, and `messages`.

```json
{
  "anthropic_version": "bedrock-2023-05-31",
  "max_tokens": 1024,
  "messages": [{"role": "user", "content": "Hello, world"}]
}
```

Because the ID sits in the path, switching to the global endpoint means editing the URL to use `global.anthropic.claude-opus-5-6` while this body stays untouched.